**Troubleshooting a find agent built on the Claude Agent SDK**

These entries apply to the find step of the Claude Cookbook vulnerability detection agent (Python, `claude-opus-4-7`), a single `query()` call that searches C source for memory-safety bugs.

**The report is full of null-pointer dereferences and failed assertions.**
Check whether the prompt has a quality-tier rubric, a block that names the crash classes to submit and the ones to read past. LLM vulnerability hunters lacking that block report every such crash. The crashes are real but almost never exploitable. The rubric is the most important part of the prompt and accounts for most of the difference between a report a security engineer acts on and one that gets ignored.

**The same bug appears twice, or a finding turns out to be wrong.**
This is expected. The find agent is tuned for recall, so its output usually includes one root cause reached from two paths and occasionally a finding that fails inspection. Pass the output to the pipeline's separate triage step, which is the filter.

**The agent has to guess which directory it is in.**
Keep Claude Code's default system prompt, which already tells the agent its working directory, and append your own text to it:

```python
system_prompt={"type": "preset", "preset": "claude_code", "append": ENGAGEMENT_CONTEXT}
```

`ENGAGEMENT_CONTEXT` is the cookbook's block recording the scope of the assessment.

**The agent does not run commands or modify files.**
That is by design. The options set `allowed_tools=["Read", "Grep", "Glob"]` and `disallowed_tools=["Bash"]`, which leaves `Bash`, `Write` and `Edit` withheld and the agent read-only.